Among its listed topics, the Anthropic and Lovable webinar "How Lovable scales with Claude" covers Claude Opus 4.1 and Sonnet's 1M context window, which was new when the webinar page was written. Anthropic's page claimed that the two "provide unmatched performance for production coding tasks", and it listed how they do so as the first thing that viewers would learn.